**Work-account sign-in handled by the operating system**

New hires at a construction company can open Claude Desktop on 3P, but signing in with their Microsoft work accounts stalls. The identity administrator is puzzled, because the app's proxy is pinned correctly with `egressProxyUrl`.

The company uses brokered Microsoft Entra sign-in, which goes through Company Portal on macOS and Web Account Manager on Windows. Both follow the OS proxy settings. The pinned key, whether `egressProxyUrl` or `egressProxyPacUrl`, doesn't route this traffic, and on the new laptops no OS proxy was ever configured.

He sets the OS proxy settings through the MDM that manages the devices, for Macs and Windows PCs alike. The pinned key stays in place for the traffic it does cover, such as the app window, in-app sign-in and the connection test.